A regional prefix can stand where `global.` normally appears in an Amazon Bedrock model ID on the `bedrock-runtime` endpoint, and this holds for Claude Haiku 4.5 and Claude Haiku 5.5 alike. With the global prefix, a migration changes one string into another:

```text
Before (Claude Haiku 4.5): global.anthropic.claude-haiku-4-5-20251001-v1:0
After (Claude Haiku 5.5):  global.anthropic.claude-haiku-5-5
```

An integration on `bedrock-runtime` that wants Claude Haiku 5.5 therefore sends `global.anthropic.claude-haiku-5-5` or a form with a regional prefix.